Does a Claude request sent through Amazon Bedrock need a beta header in order to carry search results as content blocks? As of November 21, 2025, it did not. On that day Anthropic announced Bedrock availability, with no beta header required, for the feature named search result content blocks. Bedrock was the platform that this change covered.